Greta, a junior engineer at a logistics firm, pasted her credentials into a token script, ran the company's Linux video bot, and got back "Auth failed". She is not sure whether the C++ code or her token is to blame.

For this message, the Zoom Video SDK Linux session-join example in the partner-built Zoom plugin points to the token generation: check the `SDK_KEY` and `SDK_SECRET` used to create the JWT. In the example's Python generator, the key goes into the payload as `app_key` and the secret signs the token:

```python
SDK_KEY = "YOUR_SDK_KEY"
SDK_SECRET = "YOUR_SDK_SECRET"
```

```python
token = jwt.encode(payload, sdk_secret, algorithm="HS256")
```

Greta compares both values with her actual SDK credentials and confirms that the placeholders were replaced.